A physician planning her first trial has chosen the main outcome she wants to improve, but her draft says only that it "will be measured." She needs to know what else to spell out. For the primary endpoint in Section 8.1, Anthropic's clinical-trial-protocol skill, in its life-sciences repository, tells Claude to describe the measurement procedure in detail. The instrument or scale gets its name, range and clinically meaningful difference, plus a validation reference if it is a validated scale. Timing follows the Schedule of Activities. The text names the assessor: a trained investigator, blinded assessor, central reader or participant self-report. It also covers standardization procedures, such as training and quality control, and data collection through source documents and entry in the electronic Case Report Form (eCRF). Each of the 2-5 secondary endpoints gets similar detail.